At the top of the page sits a dedicated panel for the #1 Priority, while connectors that were unavailable get only a single quiet line in the appendix. Three stat tiles show cash balance, MTD (month-to-date) revenue and weighted pipeline together with their changes. Status pills reading good, warn or critical stand in for the 🟢/🟡/🔴 section ratings, and a table with tabular-nums amount columns holds the watch-list risks. This is the HTML page design in Anthropic's business-pulse skill from the small-business plugin.